**Q: I organize my Claude Code sessions into groups in VS Code, and I remember the cap being 1,000 per project. Is that still right?**

That was the old number. Claude Code 2.1.334 raised the VS Code extension's limit on grouped sessions from 1,000 to 10,000 per project, a tenfold increase. The limit is counted per project. The same release also added a notice for the case where you run up against it: when adding to a group would exceed the limit, the extension tells you so. On 2.1.334, then, the figure to keep in mind is 10,000 grouped sessions for each project.